Claude Managed Agents (beta) leaves several decisions with the developer after a Messages API loop is migrated. The system prompt and model use the same fields as before and now sit on the agent definition. Custom tools remain yours to declare and run. Web search and web fetch settings are still yours to set, although `max_uses`, `citations` and `cache_control` are unavailable. Context is also under your control, and it can be injected through the system prompt, file resources or skills.